"Are we the only ones who feel unready to oversee this?" a risk manager at a hospital group asks after a meeting about AI agents. He wants to know whether his unease is unusual among similar companies.

It is common, according to Deloitte's 2026 State of AI in the Life Sciences and Healthcare Industry report. That report found that just 28 percent of healthcare and life sciences companies felt ready to handle the risk and governance that come with agentic AI. The figure was lower than the 34 percent who felt highly prepared to adopt it, and well below the 72 percent who planned to deploy it in the next two years.

He can find all three Deloitte numbers quoted in Anthropic's Enterprise AI Transformation Guide for Life Sciences, whose three-step adoption approach includes governance in its first step, alongside strategy and stakeholder alignment.